**Limiting computer use to a fixed set of apps**

To restrict Claude so that it can ask to use only certain apps on members' computers, an organization keeps an allowed apps list for computer use, which takes effect while that list is in use. An empty list permits no app, and the Compliance API shows it as a `current_value` of 0; this count of app IDs is always present. When `previous_value` is null, there are two possible causes: nothing had been saved yet, or the stored list was unreadable. These edits carry the type `claude_computer_use_allowed_apps_changed` (`ClaudeComputerUseAllowedAppsChanged`).